**Redacting a memory version with a gcloud access token**

The command `gcloud auth application-default print-access-token` supplies the credential when a memory version, meaning a single recorded change to a Claude memory, is redacted through `claude.googleapis.com`. Both the project and the workspace ID are written into the URL, ahead of the memory store ID and the version ID.

```bash
curl https://claude.googleapis.com/v1/projects/$ANTHROPIC_GOOGLE_CLOUD_PROJECT/locations/global/workspaces/$ANTHROPIC_GOOGLE_CLOUD_WORKSPACE_ID/invoke/v1/memory_stores/$MEMORY_STORE_ID/memory_versions/$MEMORY_VERSION_ID/redact \
    -X POST \
    -H 'Content-Length: 0' \
    -H 'anthropic-version: 2026-10-21' \
    -H 'anthropic-beta: agent-memory-2026-07-22' \
    -H "Authorization: Bearer $(gcloud auth application-default print-access-token)"
```

Sent this way, the request runs the beta endpoint Redact a Memory Version on Google Cloud (Anthropic managed).